Seeing the same `tool_use_id` answered twice in a Claude Messages API conversation is not necessarily a bug. If the earlier block has `status: "running"`, the application was acknowledging a slow call at once and leaving it open, and the later block for that call reports what happened. This pattern of an immediate running answer followed by another `tool_result` for the same call is what the async tools feature consists of. The earlier block looks like this:

```json
{ "type": "tool_result", "tool_use_id": "toolu_01", "content": "Started job 12. The tests are still running.", "status": "running" }
```